**Questions from a first MCP tunnel rollout in Claude Enterprise**

These four questions cover both ends of a rollout: checking the release with cosign before installing, and signing members in to a connector that uses the tunnel. A research preview tunnel follows these answers only on release 3.0.0 or later.

*Cosign stopped with `tuf refresh failed`. Can we install now and verify later?*
No. A chart or image that fails verification must not be installed or run. Permit the connection to `tuf-repo-cdn.sigstore.dev`, or do the verification on a different machine.

*What if it prints `no signatures found`?*
Look at your inputs first. Cosign has to be at version 3 or later, the address has to be the public `us-docker.pkg.dev` one, and the digest has to match the published MCP tunnel releases. Run the verification again. If the message survives those checks, or if cosign reports some third error, take it to your Anthropic account team.

*Members start signing in and land on a tunnel address that won't load. What changes?*
Their browsers need a sign-in URL that they can reach. Pick the method by which Claude finds the OAuth endpoints and apply it. If that method is a Tunnel OAuth configuration, the reachable URL goes in **Authorization endpoint**.

*The browser sign-in finishes, so why does the connector stay disconnected?*
Usually Claude can't reach the token endpoint. Add a route that sends the authorization server through the tunnel. Then work with an Owner to put that route's tunnel hostname in **Token endpoint**, and in **Registration endpoint** if one is set. Watch the proxy's log during a sign-in for the token request and the authorization server's answer, and tell members that they must connect again.